While cleaning up a nonprofit's volunteer wiki, Fatima ran a script that removed forty outdated Confluence Cloud pages. Her director has two questions: are the pages gone for good, and if not, how would they be?

They are in the trash. The confluence-api skill's endpoint reference in Anthropic's claude-tag-plugins repository says that deletes are soft, meaning a DELETE request moves content to the trash by default:

```
DELETE /api/v2/pages/{id}
```

Permanent removal takes an extra parameter:

```
DELETE /api/v2/pages/{id}?purge=true
```

Two conditions apply to `?purge=true`. It is admin only, and it only works on content that has already been trashed. Erasing a live page permanently is therefore a two-step job: a plain DELETE first, then the purge. Fatima's forty pages have had the first step, so an admin could purge them now.